# Worked example: reading `claude plugin details` for a Claude Code plugin

An installed Claude Code plugin named `formatter` has two skills, a command, an agent, a hook and an MCP server. To see what it adds to Claude's context, run this in your shell, not at the prompt of a running Claude Code session:

```bash
claude plugin details formatter
```

The plugin has to be loaded, which means installed, in a skills directory, or passed with `--plugin-dir` in the same command.

The report opens with the plugin's name, version, description and source. A component inventory follows (skills, agents, hooks, MCP servers and LSP servers), then permissions, the projected always-on token cost and a rounded table with one row per skill, agent or command. Here are two excerpts:

```text
Component inventory
  Skills (3)  format-all, format-code, lint-fix
  Agents (1)  style-reviewer
```

```text
Per-component (rounded)
  component       always-on  on-invoke
  format-code           ~40        ~30
  lint-fix              ~50        ~30
  style-reviewer        ~40        ~40
  format-all           < 20        ~30
```

The inventory lists three skills although the plugin has two. The third entry, `format-all`, is the command, because commands are counted with skills and appear under `Skills`.

Each table row has two numbers. The always-on share is added to every session in which the plugin is enabled. The on-invoke cost is the component's body, which loads only when that component runs and is paid each time a skill or agent fires. Scanning the always-on column shows that `lint-fix`, at about 50 tokens, contributes most to every session, while `format-all` contributes fewer than 20. In the on-invoke column, `style-reviewer` is the largest at about 40 tokens.

All of these token counts are estimates and may differ from actual usage.